Anthropic's one-line triage instruction fixes the shape of the reply, lists the allowed values, caps the reason, and forbids further text:

```text
4. Finish with exactly one line in this form: DECISION | LABEL | REASON where DECISION is one of: triage-now, needs-info, close-duplicate; LABEL is one of: bug-confirmed, needs-more-info, duplicate-candidate, feature-request, upstream-issue, perf, ui-polish; REASON is one clause under 15 words. Output nothing after that line.
```

On Claude Sonnet 5, across a 20-issue job run on August 18, 2026, it used 39% fewer output tokens than a two-line baseline. That baseline, as sent, already included the words "Be concise."